**Decision guide: runtime, model access, and credentials in `/scaffold-commerce-agent`**

The `/scaffold-commerce-agent` command, part of the commerce-builder Claude Code plugin in the anthropics/commerce-agents repository, interviews you before it scaffolds a shopping or merchant agent. Several of its questions concern infrastructure.

*Which language is the project in?* With Python, the project imports the commerce-agents packages. With any other language, it ports them.

*Which path will the agent run on?* The choices are the Messages API runtime, the Agent SDK, and Managed Agents. Skip the question and the agent becomes its own service on the Messages API runtime, over the reference's in-memory session store, with a TODO that names your app's store.

*How will requests reach the model?*
- Through the Anthropic API, which is the default.
- Through a cloud platform, for which `docs/deployment.md` supplies the client class and the model ids.
- Through a gateway, on the condition that it serves `/v1/messages` with streaming.

*How does the backend authenticate to your systems?* The credential is either a service credential or a user token that your gateway exchanges. In both cases the host resolves it from the session, and the backend attaches it server-side.

*Does any flow have a fixed order of steps?* A sequence such as verify, then credit check, then submit keeps its state in the backend, which refuses a call that arrives out of order.

*Can a caller be a guest?* Record the answer during the interview. In this design, a guest who signs in starts a new session.